The dispatcher at a towing company wants the night phone agent to start passing callers to a human driver, and to stop sending a text message that has gone out of date. He is unsure whether stopping the text means destroying it for good.

In Synthflow, a service for AI voice agents, abilities such as call transfers and SMS are called actions, and the Synthflow connector in the Claude marketplace includes these tools for them:

- `create_action`
- `attach_action_to_agent`
- `detach_action_from_agent`
- `delete_action`

Creating and attaching are separate tools, so the transfer involves `create_action` and `attach_action_to_agent`. Detaching and deleting are separate as well: `detach_action_from_agent` is named for taking the text action off the agent, and `delete_action` for removing the action. According to the connector's listing, destructive actions like deletions are clearly marked and confirmed.